The estate-and-tax-brief skill in Anthropic's Claude for Financial Advisors plugin tells Claude to keep each citation beside its value, or in a numbered note under the table that the value points to. A citation names its system, keeps its citation id and page, and is shortened only in the document's name. Links returned under `sources:` go whole beside the system's name in set places: the Actual titling / beneficiary cell, the first line of the part that a read fills, or a "Nothing found" sentence or pending marker. A separate list of links is never used.